A Linked billing app, the OAuth app through which a product's customers pay for Claude usage from their own Claude organization, has four things once its setup in the Claude Console is complete: a client ID, client authentication, an operator service account, and a default workspace. The developer has also made one decision by then, namely whether the app gets refresh tokens. Linked billing is in beta on the Claude API.